`~/.config/zoomus.conf` is the audio configuration file that the partner-built Zoom plugin (anthropics/knowledge-work-plugins) creates for a Zoom Meeting SDK app on Linux. It contains a `[General]` heading and one setting, `system.audio.type=default`. Two places in the plugin's Linux reference write it: the headless PulseAudio script and the Dockerfile, which does so with these lines:

```dockerfile
# Setup audio config
RUN mkdir -p ~/.config && \
    echo "[General]" > ~/.config/zoomus.conf && \
    echo "system.audio.type=default" >> ~/.config/zoomus.conf
```